# Which plugin-dev skill to call on: a decision guide

Anthropic's plugin-dev toolkit for Claude Code plugins gives each of its skills a list of trigger phrases, wording that causes the skill to load. This guide matches four kinds of task to a skill and its phrases.

**You want a slash command.** The command-development skill responds to "create a slash command", "add a command", "command frontmatter", "define command arguments" and "organize commands".

**You want an autonomous agent.** Choose agent-development when creating autonomous agents, defining agent behavior, or implementing AI-assisted agent generation. Phrases such as "create an agent", "add an agent", "write a subagent", "agent frontmatter" and "autonomous agent" trigger it. It offers system prompt design patterns for analysis, generation, validation and orchestration, along with validation rules and AI-assisted generation that uses Claude Code's own prompt.

**You want a new skill, or a better one.** The skill-development skill handles both creating skills for plugins and improving existing skill quality. Its triggers include "create a skill", "add a skill to plugin", "write a new skill", "improve skill description" and "organize skill content". It adapts the skill-creator methodology for Claude Code plugins and points to plugin-dev's own skills as templates to study.

**You want stored settings.** Say "plugin settings", "store plugin configuration", ".local.md files", "plugin state files", "read YAML frontmatter" or "per-project plugin settings" to reach plugin-settings. It comes with 3 examples (a read-settings hook, a create-settings command, templates), 2 reference docs (parsing-techniques, real-world-examples), and the scripts `validate-settings.sh` and `parse-frontmatter.sh`.